**Q: Counted pure virtuals in the Zoom Windows Meeting SDK headers and expected 6 for both auth and meeting. Same number, yes?**

No, the two headers differ. For SDK v6.7.2.26830, the Virtual Method Implementation Guide in the partner-built Zoom plugin for Claude says the count should be 6 for `SDK/x64/h/auth_service_interface.h` and 9 for `SDK/x64/h/meeting_service_interface.h`:

```bash
grep -c "= 0" SDK/x64/h/auth_service_interface.h      # Should be 6
grep -c "= 0" SDK/x64/h/meeting_service_interface.h   # Should be 9
```

A pure virtual method is one declared with `= 0`, which your listener class has to implement, and `grep -c` counts the lines that contain that text. The expected figures of 6 and 9 apply to v6.7.2.26830, and other SDK versions may have different required methods.